**Cost Basis Roll Forward (TRES Finance report)**

Cost Basis Roll Forward is the TRES Finance report that bridges opening cost basis to closing cost basis. It is filed under Cost Basis Reports with the API type `COST_BASIS_ROLL_FORWARD`. The tres-report-advisor catalog in the TRES Finance plugin for Claude Code describes three tabs: Summary, Inventory Reconciliation and raw_data, which has 29 columns. Key columns include Open/Close Cost Basis ($), Open/Close Inventory (T), Acquisitions (T/$), Disposals (T/$), Fees (T/$), Realized Gains ($), Unrealized Gains ($) and Check columns. Here T stands for token amounts and $ for fiat values.